Who is allowed to pull the plug? At a company that sells bike-rental software, a new hire notices the station-rebalancing agent overwriting configuration files. A colleague created the agent, and the new hire is not an administrator, so she wonders whether her own login is enough.

On a self-hosted Claude Managed Agents server, pausing an agent (interrupting its sessions and refusing new work) calls for the single sign-on token of an administrator or of the agent's creator. Her own token is neither, so she should reach the colleague or an administrator.

There is an alternative credential. When the server has no single sign-on, or a token can't be obtained, the server API key works in place of a token. It isn't guaranteed to work, because the server's single sign-on settings can refuse the key.